**Claude Code 2.1.45 and 2.1.46**

Claude Code 2.1.45 is the release that added support for the Claude Sonnet 4.6 model. The release that followed it, Claude Code 2.1.46, lists a single change in the changelog: it added support for using claude.ai MCP connectors in Claude Code, Anthropic's agentic coding tool for the terminal.